# Troubleshooting: getting started with a Linked billing app

Linked billing is a beta Claude API feature through which customers pay for Claude usage in your product from their own Claude organization. These entries cover problems that come up while setting up its OAuth app in the Claude Console.

**You can't carry out a setup step.** Check your role. All steps of the setup call for the Admin role in your Claude organization.

**Your organization is billed through a cloud marketplace.** Such an organization can't bill customers with Linked billing. The feature requires that Anthropic bill you directly for API usage, through prepaid credits or invoiced billing.

**The app's page shows a warning right after creation.** This is expected if you chose **Skip for now** on the client authentication dialog and the **API authentication** screen. Skipping is allowed, and the page keeps pointing to the next item until you supply those settings.

**A customer can't link the new app.** Every new app begins in testing. While it isn't live, linking is limited to the people on its **Test users** list, so see whether the person is on that list.

**Customers see initials in place of your brand.** No logo has been uploaded. Provide a square PNG or JPEG whose sides measure 256 to 2,048 pixels and whose size is 2 MB or less. The upload saves immediately. The homepage is entered on the **Appearance** tab and needs **Save changes**.